Sixty admin tools can be offered to Claude with none of them in its context at the start. In `03_tool_search.py`, from the Building blocks code-along in Anthropic's `anthropics/cwc-workshops` repository, each one carries `defer_loading: True`. The output shows `search →` (Claude querying the catalog), `loaded →` (the only definitions that entered the context) and `call →`, followed by a token comparison. The feature behind this is the tool search tool, which the workshop README calls generally available for catalogs of up to 10,000 tools.